A root-absolute call such as `fetch('/api/sessions')` is the form to avoid once a Zoom Realtime Media Streams (RTMS) app sits behind nginx with a path prefix like `/my-app/`. API calls there must use relative paths. The fix is to take `window.location.pathname`, remove a trailing slash, and build each request URL on the result:

```javascript
const basePath = window.location.pathname.replace(/\/$/, '');
fetch(`${basePath}/api/sessions`);  // NOT fetch('/api/sessions')
```

The Zoom plugin's RTMS quickstart, in Anthropic's knowledge-work-plugins repository, names that computed prefix `basePath`.